Ana, a technical writer, had one Claude Code session gather a large export of documentation text and asked it to hand everything to a second session on the same machine for editing. The send failed with `Message too large for cross-session delivery`, and the second session received nothing.

Resending identical text fails again, so the message has to get under the 1,048,576-character limit. She can ask Claude to do any of three things:

* Summarize the message.
* Put the bulk content in a file and send the file's path.
* Split the content across several shorter messages.

Since her editing session needs the full text, a summary would lose too much, so she writes: "Save the export to a file and send the other session its path."